**Common mistakes listed in Anthropic's prompt engineering guide**

Anthropic's "Best practices for prompt engineering for 2026" (November 10, 2025) lists six mistakes to avoid. They are over-engineering, ignoring the basics, assuming the AI reads minds, using every technique at once, forgetting to iterate, and relying on outdated techniques. On the basics, the guide says advanced techniques won't help if the core prompt is unclear or vague. On outdated methods, it says XML tags and heavy role prompting (assigning the AI an expert persona) are less necessary with modern models.